The Anthropic SDK client shouldn't be constructed at all for a customer whose Linked billing access token is missing. In the Claude Platform OAuth beta, that token is the credential that bills only the linked customer. Handed a null token, the SDK might fall back to your own credential, and the request bills you. In Python, check the result of your lookup first:

```python
if not customer_access_token:
    raise RuntimeError("No access token for this customer")

client = anthropic.Anthropic(auth_token=customer_access_token)
```